**`using` directives for OpenTelemetry tracing with the Anthropic C# SDK**

*Which namespaces? I can't resolve `OpenTelemetryContentMode` or `TraceContextPropagator`.*

`OpenTelemetryContentMode` is in `Anthropic.Core`, and `TraceContextPropagator` is in `OpenTelemetry.Context.Propagation`, together with `PropagationContext`. Six namespaces cover the code for tracing Claude API calls from C#:

```csharp
using Anthropic;
using Anthropic.Core;                      // OpenTelemetryContentMode
using System.Diagnostics;                  // ActivitySource, Activity
using OpenTelemetry;
using OpenTelemetry.Context.Propagation;   // TraceContextPropagator, PropagationContext
using OpenTelemetry.Trace;
```

`System.Diagnostics` supplies `ActivitySource` and `Activity`, which you use when creating your own spans around SDK calls or reading the active span. The propagation types come into play when you call the API without the SDK and inject trace context into request headers yourself. `OpenTelemetryContentMode` is the type you use when configuring a client to record content.